For a weekend trivia-night app, one developer wants Claude to fetch team scores through a couple of Java functions. Nothing special happens around those calls, yet the draft code is mostly plumbing: check why the response stopped, run whatever was requested, package the output, send everything again.

The Anthropic Java SDK has a tool runner for this case. Tools are the app functions that Claude can ask to call, and the tool runner runs them and sends the results on the developer's behalf. The deciding question is whether the app needs custom control over tool execution. The trivia app needs none, so the tool runner is the fit. An app that does need such control writes the loop by hand on the beta messages API, checking for `BetaStopReason.TOOL_USE` and returning each result in a `BetaToolResultBlockParam`.